`cache_creation_input_tokens` that nearly matches the full conversation size on every Claude API request is an unhealthy prompt caching signature. Three explanations are possible:

1. The prefix is being rewritten upstream of the breakpoint.
2. Thinking is enabled on a model that strips prior-turn thinking blocks.
3. One turn appends more than 20 positions, exceeding the 20-block lookback window.

Payload diffing and cache diagnostics cannot localize the second and third causes.